**First time doing an SDK upgrade, so sorry if this is basic. All I pass to the client is a timeout in seconds and a retry count. Does this `httpx2` thing affect me?**

No edits are needed for that setup. `httpx2` is the maintained, API-compatible fork of `httpx`, with the same classes and the same behaviour, and the `anthropic` Python SDK 1.x uses it for HTTP. The switch matters only when `httpx` objects are handed to the SDK or received from it. Plain values are not such objects, so this works as written:

```python
from anthropic import Anthropic

client = Anthropic(timeout=30.0, max_retries=3)
```

It becomes relevant if you later pass something like an `httpx.Timeout` or a custom client, which must then come from `httpx2`.